**Q: I'm new to Claude Code and want to set it up properly. Can I treat the configs in claude-code-playground as Anthropic's recommended way of doing things?**

You shouldn't read them that way. The README of anthropics/claude-code-playground says: "Nothing here is best-practice canon." It asks readers to treat the repository as "here is what we did", not "here is what you should do". The hooks, `CLAUDE.md` files and `settings.json` examples show choices that the Anthropic DevRel team actually made for its own setups. They are a record of that team's practice, offered as examples to look at, and the team does not present them as instructions or as a standard to follow.